**Q: I'd like my app to manage which numbers an individual Zoom Phone user can show as their custom outbound caller ID. What scopes are involved?**

Zoom calls these customized outbound caller ID phone numbers, and the user-level endpoints have their own granular OAuth scopes. The Zoom plugin's scopes reference, in Anthropic's `knowledge-work-plugins` repository, lists `phone:write:user_customized_number` for adding numbers, `phone:delete:user_customized_number` for removing them, and `phone:read:list_user_customized_number` for listing them. Notice that the listing scope has `list_` in its resource name.

Each of the three is available unsuffixed, with `:admin`, or with `:master`, such as `phone:write:user_customized_number:admin`. The equivalent scopes for a phone site use `site_customized_number` and `list_site_customized_number` instead, and those are listed only with `:admin` or `:master`.